**Who on our team should be the one at the keyboard in the Verification Portal? We're on Claude Enterprise and also have a Claude Console org.**

Pick someone whose role can link cloud accounts. In the Claude Console, that role is Admin. On a Claude Team or Claude Enterprise plan, it's Owner or Primary Owner. Holding the role in a single organization may not be enough, since the person needs it in every organization that's linked to yours in the portal. If your Enterprise organization and your Console organization are linked to each other there, choose someone who is Owner or Primary Owner in the first and Admin in the second.